**v2.1.76: where Claude Code's elicitation support begins**

Version v2.1.76 is the point from which Claude Code supports MCP elicitation, the mechanism by which a server pauses a tool call to request structured user input, and the support covers `form` mode and `url` mode. The other two hosts are less certain: claude.ai is marked unknown, while Claude Desktop is marked "Unconfirmed — likely not yet or very recent." These statuses come from the `build-mcp-server` skill in Anthropic's `mcp-server-dev` plugin, whose elicitation reference warns that support among hosts is new.